**I'm checking tool results in a Claude Code `PostToolUse` hook and exiting 2 when they look bad. The change still happened. How do I actually halt things after tools run?**

By the time `PostToolUse` fires, the tool has already run, so exit code 2 can't block it. Claude Code only shows your stderr to Claude. `PostToolUseFailure` works the same way, because the tool has already failed.

The post-tool event that can block is `PostToolBatch`. Exit code 2 from that hook stops the agentic loop before the next model call. If the goal is to keep the tool call from running in the first place, put the check in `PreToolUse`, where exit 2 blocks the call.